Environments were added to Code in Claude Desktop v2.42304.0 (2026-10-15), though not then in third-party deployments. An environment is a saved folder, SSH host, cloud environment or Remote Control machine, with a worktree and branch setting for each folder. The user picks one when starting a session. The "Save as environment" control at the top of a session saves the place where that session started.